Fiona Fung, Director of Engineering for Claude Code and Claude Cowork, left her audience at Code w/ Claude SF 2026 with one main piece of advice for getting started with an AI-native engineering org: "pick your noisiest workflow." By that she meant it could be the most expensive workflow, the one a leader might be dreading, or the one the team doesn't look forward to. She advised asking two questions about it in order. The first is whether it is still serving its purpose, and, if the answer is yes, the second is whether it can be automated.